**Q: I run Claude Code in an unprivileged Docker container and the sandbox fails with `Can't mount proc on /newroot/proc`. Is there a way around it?**

There is: `sandbox.enableWeakerNestedSandbox`. In an unprivileged Docker container, bubblewrap can't mount a fresh `/proc`, which is what Claude Code's Linux sandbox does when this Boolean is at its default, `false`. Set it to `true` and the inner sandbox bind-mounts the `/proc` the container already has.

```json
{
  "sandbox": {
    "enabled": true,
    "enableWeakerNestedSandbox": true
  }
}
```

Security is lower this way, since process information that a fresh mount would conceal becomes visible. Turn it on only if the outer container already gives you the isolation you need. The setting applies to Linux and WSL2 only.